**Glossary: compaction terms for Claude's preserved thinking**

*Preserved thinking.* On Claude Fable 5.2 and 5.1, Claude Mythos 5.2 and 5.1, Opus 5.5+, Sonnet 5.5+ and Claude Haiku 5.5, a check that a replayed `thinking` block is preceded by the same system prompt, tools and messages that existed when it was produced.

*Keep-tail compaction.* The client condenses older turns into a summary and resends the most recent turns verbatim. The retained turns fail the check because the model wrote their thinking with the whole history in front of it.

*Background compaction.* The client builds a summary off the critical path and substitutes it later. Each turn produced above the swap point fails in the same manner.

*`compact-2026-09-04`.* The beta for on-demand compaction. Without it, neither keep-tail nor background compaction can be expressed on the client in append-only form, meaning a form that leaves already-sent content unchanged.

*Server-side compaction and context editing.* API features that can replace a client scheme where the product is able to use them. The check compares the conversation as the client sent it, so the API's threshold compaction and context editing never count as edits.

*Simple compaction.* The request holds the summary and the new turn. Nothing older is replayed.

*Strip.* Removal of thinking from the retained turns by the client, done deterministically and recorded. It lets a team keep its keep-tail or background scheme.

*`drop_block`.* A request setting under which the API discards invalid thinking blocks instead of failing the call. For a kept compaction scheme it forfeits the same reasoning that a strip does. The difference is one of form: the strip is explicit, and `drop_block` is a single field.